A geocaching companion ran the coordinate lookup that Claude asked for, and its Go code now holds a struct with a latitude and a longitude. The developer considered pasting the numbers into an ordinary chat line.

The Anthropic Go SDK has a purpose-built block for this. `anthropic.NewToolResultBlock` takes the ID of the tool use block that made the request, tying the output to that call. The response is serialized to JSON first, and the results are collected in a `[]anthropic.ContentBlockParamUnion`. Order matters: the assistant's reply joins the history before the user message that carries the results.

```go
messages = append(messages, message.ToParam())
toolResults := []anthropic.ContentBlockParamUnion{}

// for each tool use block in message.Content:
b, err := json.Marshal(response)
if err != nil {
	panic(err)
}
toolResults = append(toolResults, anthropic.NewToolResultBlock(block.ID, string(b), false))

// after all blocks are handled:
messages = append(messages, anthropic.NewUserMessage(toolResults...))
```

`response` is the value the lookup function returned.